**Uploaded last week, invisible to the invoicing service**

A developer at a landscaping software company uploaded a package of invoicing instructions, then sent an ordinary Messages API request asking Claude for an invoice. The request contained a model and messages only, with nothing pointing at the package.

With the Messages API, Agent Skills (packages of instructions, metadata and optional resources that Claude uses when relevant) are named in the request. Two things are needed:

1. List each Skill in `container.skills`, giving its `type` and its `skill_id`.
2. Include the code execution tool in the same request.

The second step matters because Skills run inside the code execution tool's container. If the invoicing service later needs a second Skill, say for quotes, it gets its own entry with `type` and `skill_id` in `container.skills`. Managed Agents attach skills differently, through the agent's `skills` array or a mounted GitHub repository.